**Comparison: Three AI-Related Skills in the Databricks Plugin for Claude**

The Databricks plugin in the Claude plugin marketplace includes three skills that concern AI work on Databricks. They address different things: agents, built-in functions and training workloads.

| Skill | Databricks feature | Purpose |
|---|---|---|
| `databricks-agent-bricks` | Agent Bricks | Creating Knowledge Assistants and Supervisor Agents |
| `databricks-ai-functions` | Built-in AI Functions | Using functions such as `ai_classify` and `ai_extract` |
| `databricks-ai-runtime` | Databricks AI Runtime | Submitting and managing GPU training workloads |

With `databricks-agent-bricks`, the thing created is an Agent Brick, and the skill's description names two kinds. A Knowledge Assistant (KA) handles question answering over documents. A Supervisor Agent handles multi-agent orchestration, which the description labels MAS.

By contrast, `databricks-ai-functions` is about using functions that are built into Databricks. Those named in its description include `ai_classify`, `ai_extract`, `ai_summarize`, `ai_mask`, `ai_translate`, `ai_fix_grammar`, `ai_gen`, `ai_analyze_sentiment`, `ai_similarity`, `ai_parse_document` and `ai_prep_search`.

The third skill, `databricks-ai-runtime`, is tied to the command line. It covers Databricks AI Runtime, described as the `databricks air` CLI commands, which submit GPU training workloads and manage them. Those workloads run on Databricks serverless compute.

A request for document Q&A or for coordinating several agents therefore matches the Agent Bricks skill, a request involving `ai_translate` or `ai_summarize` matches the AI Functions skill, and a request to submit GPU training through `databricks air` matches the AI Runtime skill.